Up to 28 days of sessions on the first run, roughly one day of new and changed sessions on each later run: those two scopes explain why the opening check and the later ones can differ in cost on a self-hosted Claude Managed Agents server. The later runs happen daily and look only at what appeared or changed since the check before. This is how usage of risk detection, the feature that reviews sessions with Claude Haiku 5.5, is counted.